**Q: My Claude Tag Slack settings show a "Members" dropdown with three choices under Access, and no toggle. Why is mine different?**

That is the earlier control. The **Access** group keeps the three-option **Members** dropdown while your organization's stored choice matches neither state of the toggle. Two situations cause it:

- An Enterprise organization previously chose **Open to any organization member**, which is now marked deprecated.
- A Team organization is still restricted by role from an earlier Enterprise plan.

Switch to one of the toggle's two states, meaning open to anyone in the connected Slack workspace or restricted as your plan defines it. The toggle then replaces the dropdown, and the deprecated option is no longer offered.